# Switching sandbox providers: what varies and what stays fixed

Suppose a team runs Claude Managed Agents self-hosted sandboxes (beta) on Modal and is weighing a move to Vercel. In this setup a *worker* on the chosen provider executes the agent's tool calls while Anthropic keeps running the agent. Some facts depend on the provider, and others belong to Managed Agents itself.

## What varies

The setup instructions change, because providers write their own guides. Modal and Vercel both publish one. The other platforms with a provider-published guide are AWS Lambda MicroVMs, Blaxel, Cloudflare, Daytona, E2B, Fly.io, GKE Agent Sandbox, Namespace, and Superserve.

## What stays fixed

| Property | Status on any provider |
| --- | --- |
| Zero data retention (ZDR) | Not eligible, except for self-hosted Managed Agents under Legacy ZDR |
| HIPAA | Not eligible, across all Managed Agents sub-features |
| Session transcripts | Kept until you delete them |
| Endpoints that the ZDR and HIPAA statuses apply to | `/v1/sessions`, `/v1/environments`, `/v1/agents` |

Two consequences follow for the migration plan. First, shutting down the old provider's sandboxes is not a way to remove transcripts. Sessions are stateful resources, so their transcripts remain until someone deletes them. Second, a comparison of vendors cannot change the ZDR or HIPAA rows. Those statuses attach to the three Managed Agents endpoints, and the HIPAA ineligibility extends to self-hosted sandboxes wherever the worker is hosted.